**Our monitoring flags `stop_reason: "max_tokens"` as a truncated answer, and now it fires on every Claude cache pre-warm call. Did those calls fail?**

They worked as designed. A pre-warm request is a Claude Messages API call with `max_tokens: 0`, sent only to load a prompt prefix into the cache. It returns immediately and generates nothing, so these fields in the response are normal:

```json
"content": [],
"stop_reason": "max_tokens"
```

The `usage` block is still fully populated, and it shows `output_tokens: 0`. Exclude these calls from your truncation alert.

On the bill, zero output tokens are charged. The request isn't necessarily free, though: if the prefix is not already cached, you pay for a cache write, exactly as you would on any other request.